# Troubleshooting Claude Desktop usage counts and audit exports

These entries cover the **Desktop usage** page, which shows Claude Desktop sessions and tokens per member, and the audit log export in the Enterprise Admin Console.

**The counts disappeared from the Desktop usage page.**
Check the **Report desktop usage to this organization** switch at **Organization settings > Desktop 3P > Telemetry & updates**. Turning it off stops reporting and hides the counts. It doesn't erase counts or records that Anthropic already holds.

**Some usage has no name or email.**
This is how the page shows a user who was removed from the organization. That person's counts stay in your totals with the name and email left off.

**I can't export audit events from last year.**
The export accepts only dates within the past 180 days.

**The download link in the export email no longer works.**
Links expire 24 hours after the export. An Owner or Primary Owner can run another export: open **Organization settings > Desktop 3P > Telemetry & updates**, click **Export logs** under **Compliance**, choose the dates, and click **Export**.

**A configuration save isn't in the exported CSV file.**
The file doesn't list every administrator change. Saves of the Claude Desktop configuration and permission policies are left out, and so are new API keys. The Compliance API's Activity Feed, a separate audit record, captures these changes. It does so only from the time that the Primary Owner turns on the **Compliance API** switch, so a save made before then isn't in the feed either. That switch starts recording in every organization under the same parent organization, so review what it captures there first.